`client.Messages.New`, the stable method in the Claude Go SDK, works with structured outputs when the schema is passed as a raw JSON schema. Structured outputs make Claude's response follow a schema so that code can parse it. The alternative of handing over a Go struct as the schema is a beta capability, which is why it goes through `client.Beta.Messages.New` instead of the stable method.